**Q: We already use Claude Code Managed Settings. If our Claude Enterprise connector permissions say something different, which one takes priority?**

Neither overrides the other by rank. Connector permissions, which control the connectors and tools a custom role can use, compose with Claude Code Managed Settings by most-restrictive, so in Claude Code the stricter of the two is what applies. A generous connector grant won't loosen a tighter rule in Managed Settings, and a looser Managed Settings rule won't undo a tighter connector permission. Keep this separate from how several custom roles combine with each other: across roles, connector permissions are additive and the most permissive grant is used.